Working with several terminal windows, Dmitri resumed a stopped conversation in one of them and forgot about it. Later he selected the same task in his list of background work and got `Can't open — this session is running in another terminal`.

The refusal is intended. Dmitri's list is agent view, the research-preview screen of Claude Code opened with `claude agents`, where each row is a background session. Claude Code v2.1.248 made agent view refuse to open a stopped row whose conversation was resumed in another terminal. It also made the row show `Open in a terminal` instead of appearing under `Working`. Before that release, opening the row started a second process writing to the same conversation.

To carry on, Dmitri switches to the terminal window where he resumed the conversation and continues there.